Priya, an organization owner at a state health department, opens the Claude for Government Analytics page to pull a dollar figure for a finance meeting. She sees requests and token counts, but no spend and no credit balance anywhere, and she suspects something is broken.

The likely cause is the view she has open. Outside the **Breakdown** tab (which is in beta), the Analytics page shows usage for one kind of seat tier at a time, each in its own view: **Anthropic-managed tiers** or **Self-managed tiers**. Of the two, only **Self-managed tiers** shows spend figures and the credit panel. Priya should switch to that view to see estimated spend. Each view covers only its own kind of tier, so the figures she reads in one view do not include usage from the other.